**Screening untrusted messages before they reach a session**

When your application forwards messages from people or systems you don't trust to a self-hosted Claude Managed Agents session, look at the URLs in them first. Each URL names a site, and it can deliver data to that site. Disabling web tools on your server won't prevent the load, since the Claude API can fetch linked images and documents from anywhere. This gap exists because content sent by URL falls outside your server's web and MCP settings.